**Q: Fetched a doc from Glean's getdocuments. Got the title and URL, no body text. What's missing?**

Most likely the `includeFields` setting. Real Glean omits content from a `/getdocuments` response unless the request asks for it, and the way to ask is to set `includeFields` to `["DOCUMENT_CONTENT"]`. The enterprise-search skill's API reference in anthropics/claude-tag-plugins notes that Glean-compatible backends may always include the content, so a request that returned text on one of those can come back without it on real Glean. This call requests the full text:

```bash
curl -sS "${GLEAN_BASE_URL}/rest/api/v1/getdocuments" \
  -H "Authorization: Bearer ${GLEAN_API_TOKEN}" \
  -H "Content-Type: application/json" \
  -d '{"documentSpecs": [{"id": "12345"}], "includeFields": ["DOCUMENT_CONTENT"]}'
```